**Q: I denied `mcp__ide__getDiagnostics`. That stops Claude from reading VS Code's errors everywhere, doesn't it?**

That rule covers only the Claude Code CLI. Claude reads VS Code's errors and warnings with a different tool in each place: `mcp__ide__getDiagnostics` in the CLI and `mcp__claude-vscode__getDiagnostics` in the VS Code extension's chat panel. The chat panel's tool requires Claude Code v2.1.285 or later.

A hook or permission rule has to name both tools to cover both. These deny rules in `~/.claude/settings.json` block the pair:

```json
{
  "permissions": {
    "deny": [
      "mcp__ide__getDiagnostics",
      "mcp__claude-vscode__getDiagnostics"
    ]
  }
}
```